When data saved by a Claude Code mod goes missing because two local sessions wrote around the same time, two habits reduce how often it happens. Where items are independent, split them across separate keys so sessions don't touch each other's data. Where several sessions must change one value, read it afresh in the callback just before saving. Both habits apply to `$.store`, where a `get` and the following `set` are not atomic, so the fresh read only narrows the window in which another session's write can be lost.